**Five mistaken assumptions about Claude Opus 5 as a coding agent**

*"Our Claude Opus 4.8 prompts will have to be rebuilt."* Existing Opus 4.8 prompts perform well on Claude Opus 5 out of the box. The model is built for complex agentic coding and enterprise work, and long-horizon agentic tasks are a particular strength.

*"A big task should be revealed one piece at a time."* Claude Opus 5 performs best when the complete task specification comes first and the model is then left to run. It completes full tasks, without leaving stubs or placeholders in place of the work.

*"A one-line edit will show how much the model has improved."* Claude Opus 5 handles easier tasks such as single-turn edits well, but there the gap from prior models is smaller. Its greatest strength lies in difficult coding: larger refactors, multifile features, and end-to-end feature work.

*"The large context window is an upper tier, and quality fades deep into it."* The context window, the amount of input the model can hold at once, is 1M tokens on Claude Opus 5. That size is the default as well as the maximum. The model's reasoning, tool calling, and instruction following stay consistent throughout the window.

*"Parallel agents will overwrite each other, so coordination is the main worry."* Subagents are additional agents to which the main model delegates work. Claude Opus 5 coordinates teams of them well, including writer-verifier patterns in which one agent produces work and another checks it, and overwriting happens in few cases. Cost still calls for a decision: on cost-sensitive workloads, delegation to subagents should be capped.